**Q: I'm new to this. Claude tried to start Chromium on my Linux machine and got `No usable sandbox!`. Does that mean Claude Code's sandbox is broken?**

That message comes from Chromium. Two sandboxes are involved: Claude Code's Bash sandboxing, which restricts Claude's shell commands, and Chromium's own sandbox for web content. Chromium is a program that creates user namespaces, and on Linux and WSL2 such programs can fail when they run inside a Claude Code sandboxed command.

The fix for this error is to pass Chromium the following flag:

```
--no-sandbox
```

Be aware of what the flag changes: it turns off Chromium's sandbox for web content, so pages are loaded without that protection.